The Region in which a platform created an end customer's Bedrock project decides where that customer's Claude requests go under Enterprise Frontier Safeguards (EFS), the feature that retains prompts and responses in customer-controlled storage. A platform whose end customers have projects in different Regions therefore picks the destination per customer. Application inference profiles are off the table for these calls, because naming an end customer's project rules them out. In every case the destination on Amazon Bedrock is the `bedrock-runtime` endpoint of the project's own Region.